A finance team lead has an agent build budget spreadsheets and is drafting the criteria a checker will apply. She worries about being too demanding, since every rejection means another round of work.

In Outcomes, the Claude Managed Agents (beta) feature that pairs a writer agent with a rubric-driven grader, the two errors have unequal costs. A grader that is too strict costs one extra loop. A grader that is too lenient ends the loop with the bad version still in place.

Her rubric should therefore make the grader earn a satisfied verdict by requiring concrete evidence before it passes anything. Suitable evidence includes a fetched page, a traced formula, or a file:line reference. For her spreadsheets, a criterion can ask the grader to trace the formula behind each total and report what it found before passing that item.